Four values connect Google Workspace's custom SAML app to Claude during the initial single sign-on setup. Two are copied from the WorkOS setup flow in Claude's organization settings: the ACS URL and the Entity ID. The other two are selected in the Google Admin console: EMAIL as the Name ID format, and Basic Information > Primary email as the Name ID. All four belong in the service provider details step of the app named "Claude."